An astronomy club's observing planner prints the raw reply from `claude-opus-5-6` and searches the string for tool names to work out what was requested. The trick breaks once a member asks about cloud cover and moonrise together.

The Python SDK for the Claude API exposes each request as a `tool_use` block in `response.content`. Filtering on `block.type` collects them, and more than one means parallel tool use occurred. Each block offers `name` for dispatch, `input` for the arguments, and `id` for the result's `tool_use_id`. Below, `handlers` is the planner's own dictionary of functions:

```python
tool_uses = [block for block in response.content if block.type == "tool_use"]
if len(tool_uses) > 1:
    print("Parallel tool calls detected")

tool_results = []
for tool_use in tool_uses:
    result = handlers[tool_use.name](tool_use.input)
    tool_results.append(
        {"type": "tool_result", "tool_use_id": tool_use.id, "content": result}
    )
```

All of `tool_results` goes back in one user message.